An agent, as defined in the Claude Academy course AI Fluency for Scientists (beta), is an AI that works toward a goal on its own. It operates in a loop: take a step, check what came back, decide what to do next, and repeat until the job is done. The definition opens lesson 29, "Learn what an agent is", a 7-minute exercise in which learners build an agent that sends a weekly report on what is new in their field.